Reviewers of a regulatory draft from Claude Cowork often want it to read like their team's own work and to show where to look first. For matching structure and voice, place an earlier applicability brief worth imitating in the working folder that Claude reads from. For knowing which calls on whether a provision applies deserve the first check, extend the prompt with "flag any provision where you're not sure it applies to us."